A vineyard group's developer publishes a plugin called `harvest-planner` for the first time and gets this back from the Plugins API in his Claude Enterprise organization:

```json
{
  "type": "error",
  "error": {
    "type": "invalid_request_error",
    "message": "...",
    "details": {
      "error_code": "plugin_name_taken",
      "plugin_id": "plugin_01Hq3vX8kZcN2mB7pR4tY9wL"
    }
  },
  "request_id": "req_018EeWyXxfu5pfWkrYcMdjWG"
}
```

The `409` means the marketplace already holds that name. The returned ID is tempting as an upload target, but someone else might have made that plugin. Fetching it with `GET /v1/organizations/plugins/{plugin_id}` and reading `created_by` shows who, although the field is `null` when no creator is recorded.

He should upload versions to that plugin only if it is the one he meant to update. When it is a different plugin, or when `plugin_id` is absent from the error, the right move is to upload under another name.